AI Fluency for Scientists (beta) is a course on Claude Academy, structured as a program that teaches working scientists how to approach their work in an AI-fluent way. It contains 40 lessons and takes about 3 hours in total. Individual lessons run from 2 to 7 minutes, and most of them are hands-on exercises carried out in Claude. The course does not award a completion badge.